Noise on a custom hillclimb results page is stated in plain words. The page reports how variants of a Claude app scored against an eval over successive rounds, and each score has its qualifier right beside it: either the interval or the phrase "within noise". Colour and bold type are reserved for changes that clear noise, so a difference that does not clear it gets no emphasis.